AWS Cost Explorer shows Claude Platform on AWS spending as aggregated Claude Consumption Units (CCUs), the $0.01 USD units in which the platform invoices usage. For a real-time breakdown of that cost, the tool is the Claude Console, which Claude Platform on AWS customers access through the AWS Console. Azure Cost Management plays the aggregate role for Claude in Microsoft Foundry, where it likewise shows aggregated CCUs.